**Q: New to this API. What values go in the filters for plugin, user and group on the plugin usage endpoint? I only have our group's raw UUID.**

A raw UUID works. For `filter[]` on the Claude API's beta `GET /v1/organizations/analytics/plugins`, the `rbac_group_id` dimension accepts either a bare group UUID or the tagged id (`rbac_group_...`) that appears in responses and in the spend-limits API. It attributes by time of usage, matching users who held the group at any point during each covered UTC day.

For `user_id`, pass the tagged user id (`user_...`) as emitted in responses. For `plugin_name`, capitalization doesn't matter, because the match is case-insensitive.

```
GET /v1/organizations/analytics/plugins?date=2026-03-02&filter[]=rbac_group_id:{id}
```